**Fields cleared by RedactMemoryVersion**

RedactMemoryVersion is a `POST` operation in Claude Managed Agents (beta) that targets a single memory version, the `memver_...` snapshot of one mutation in a memory store. It clears four fields: `content`, `content_sha256`, `content_size_bytes` and `path`. The actor and the timestamps are preserved. Redaction also still works on an archived memory store.

```http
POST /v1/memory_stores/{memory_store_id}/memory_versions/{version_id}/redact
anthropic-version: 2026-10-21
anthropic-beta: agent-memory-2026-07-22
x-api-key: <key>
```